**Never asked for thinking, but it appears after upgrading to Claude Opus 5.6**

An application built on Claude Opus 4.8, 4.7, 4.6, 4.5 or 4.1 that never requested thinking ran with it off. Point the same Messages API code at `claude-opus-5-6` and a new kind of content block can arrive ahead of the answer. Those are `thinking` blocks, and they can start any response, because Claude Opus 5.6 has thinking on for all requests.